**Q: A colleague told me Ctrl+Esc focuses Claude in VS Code, but it doesn't do that on my Windows laptop. What's the right shortcut?**

On Windows, press Alt+Y. The Claude Code VS Code extension changed its Windows shortcuts in version 2.1.335, released December 3, 2026:

- Alt+Y focuses Claude.
- Shift+Alt+Y opens a new tab.

The reason for the change was that Windows takes Ctrl+Esc and Ctrl+Shift+Esc for itself. Your colleague's advice doesn't fit Windows on version 2.1.335 or later, where the two Y shortcuts are the ones to use. The release listed this as a change to the Windows shortcuts specifically.